`IZoomVideoSDKUserHelper` performs admin actions on users in the Zoom Video SDK for Windows, and the SDK object's `getUserHelper()` returns it. Every one of its five methods in the Zoom plugin's Windows API reference returns `bool`. `removeUser(user)` kicks a user from the session, and `makeHost(user)` transfers the host role. `makeManager(user)` promotes someone to manager, `revokeManager(user)` demotes a manager, and `changeName(user, name)` renames a user.